A sales operations analyst has been asked to write down what a Claude add-on contains before her team installs it. She needs the parts by name, not a general description.

The Zapier for Sales plugin on the Claude marketplace includes six named components. `call-logging` puts call summaries into the CRM (customer relationship management system), and `lead-lookup` finds contacts, leads and deals. `meeting-booked` acts on new bookings, while `new-lead-follow-up` texts or emails new leads. `proposal-tracking` sends and tracks proposals, and `sales-setup` connects the CRM, phone and calendar. Beyond those six, Zapier for Sales has a `SessionStart` component, which runs when a session starts. Her inventory therefore has seven entries: six tied to sales tasks and one tied to the start of a session.